**Q: On Zoom Video SDK 2.4.12 for Linux, I believe there are two versions of the session-leave callback, one with a reason and one without. Do I have that right, and did the share status callback change too?**

You have it right on both counts, going by the Zoom plugin's video-sdk/linux skill (anthropics/knowledge-work-plugins). For SDK 2.4.12 it says that `onSessionLeave()` and `onSessionLeave(ZoomVideoSDKSessionLeaveReason reason)` both exist on the event delegate, `IZoomVideoSDKDelegate`. The share callback `onUserShareStatusChanged` takes an `IZoomVideoSDKShareAction*` instead of the `ZoomVideoSDKShareStatus, ZoomVideoSDKShareType` pair:

```cpp
virtual void onUserShareStatusChanged(IZoomVideoSDKShareHelper*, IZoomVideoSDKUser*, IZoomVideoSDKShareAction*) override {}
```

The skill presents these as examples from 2.4.12. Since method signatures change between SDK versions, it says to always verify them against the current SDK headers.